Clustering raw customer signal into ranked themes does not require building a skill from scratch in Claude Cowork. Ready-made discovery skills, `/synthesize-research` among them, are already structured for that job. They arrive together in a package that also covers feature specs, roadmap planning, user research synthesis, stakeholder updates and tracking the competitive landscape. That package is the Product Management plugin.